**Q: After trying Claude Opus 5.6, the panel where we display Claude's reasoning recap stays empty for a while and then fills in late. Did I break my streaming code?**

Probably not. That recap is the thinking summary, and its timing is different on the new models. Anthropic's release notes of December 21, 2026 stated that on Claude Opus 5.6 and on Claude Sonnet 5.6, thinking summaries arrive after the reasoning ends. While the model is still reasoning, your panel has no summary to show. An app that displays thinking summaries live needs another progress indicator for these two models, so users can see that work is under way before the summary arrives.